Linking a Claude sign-in to an account that someone already has with your product can depend on a fresh login. Suppose a person signs in with Claude (a beta feature) while adding your connector, and you prompt them to log in before linking. If they enter the expected account, link it and show your permission screen; if they enter a different one, leave it unlinked. Claude's authorization request stays saved throughout. This procedure applies when their email address matches an existing account that needs a login first.